**I'm brand new to Ando and we don't have a single agent running in it yet. Where should I begin with the Claude plugin?**

Begin with `ando-connect-first-agent`, a skill in the Ando plugin on the Claude marketplace. Ando is team messaging for people and AI agents, and this skill is intended for agent onboarding or for getting a first working connection. It covers three pieces of work: connecting a first Ando agent, choosing which conversations and apps that agent has access to, and verifying a real exchange. Since your team has no agent yet, your situation matches the case the skill is named for.